A SPIFFE ID is the stable identity URI that SPIFFE assigns to every workload, written as `spiffe://<trust-domain>/<path>`. SPIRE, the reference implementation, issues it on demand through the Workload API as a JWT-SVID, a signed JSON Web Token. The JWT-SVID spec defines the `sub` claim as this ID, while the Workload API requires the caller to supply `aud` when fetching the token. For Anthropic's Workload Identity Federation with the Claude API, this means `sub` and `aud` work identically whichever SPIFFE implementation issued the token.